The Box connector for Claude, which links Claude to enterprise content kept in Box, gives users three ways to draw on their files. They can search Box for files. They can supply a file as context for the conversation, either by selecting it or by @-mentioning it. They can also ask questions that span several documents, a capability that uses Box AI.